Claude Opus, Claude Sonnet and Claude Haiku together contribute six supported models for retrying a refused request on another model, where application code resends a request after `stop_reason: "refusal"`. Opus has `claude-opus-5-6`, `claude-opus-5-5` and `claude-opus-5`. Sonnet has `claude-sonnet-5-6` and `claude-sonnet-5-5`. Haiku has one, `claude-haiku-5-5`, which has no server-side fallback and so depends on a retry that you write yourself.